**Q: I assumed Panther just went with Claude without comparing it to anything else. Is that how it happened?**

That isn't how Anthropic's case study tells it. Panther evaluated multiple AI models for its cloud security monitoring platform and then selected Claude. Founder Jack Naglieri explained the choice: "We selected Claude for its unmatched creativity and reasoning abilities in security rule writing, alert triage, and analysis." He added that "The model's contextual understanding and ability to process complex security scenarios stood out in our evaluation." These are Naglieri's assessments from Panther's own evaluation. The model he named for Panther's more sophisticated analysis was Claude 3.5 Sonnet.